The `claude` command starts Claude Code, Anthropic's agentic coding tool, once it has been installed. The README of the anthropics/claude-code repository describes getting started in two steps: first install Claude Code, then navigate to the project directory and run the command there:

```bash
claude
```